Anthropic's docx skill tells Claude to verify any `.docx` it writes by rendering the file and looking at it:

```bash
zip -d output.docx '*/' >/dev/null || true
python scripts/office/soffice.py --headless --convert-to pdf output.docx
pdftoppm -jpeg -r 100 output.pdf page
ls page-*.jpg
```

The first line drops the ZIP's folder entries, because Word has refused a file containing them when it was opened through a cloud co-editing service. The next lines make a PDF and then page images, which Claude reads. `pdftoppm` zero-pads page numbers to the width of the page count, as in `page-01.jpg`…`page-12.jpg`. Script paths are relative to the skill's directory.